A team that calls both `claude-opus-4-7` and `claude-opus-4-8` cannot infer one model's retirement timing from the other's. Having no date in the ID does not exempt a Claude model either, since dateless IDs (the 4.6 generation and later) are treated like the dated IDs of earlier models in this respect. Each Claude model ID comes with a distinct deprecation and retirement schedule of its own.